"Do I need a second request to learn what this proof leads to?" asks an engineer at a museum audio-guide company. His checker asks Anthropic's Access Transparency log to prove it extends an older signed snapshot, and he had planned another call for the newest snapshot.

One call is enough. In the transparency log (beta), a response from `GET /v1/compliance/transparency_log/consistency` has three fields:

```json
{
  "type": "transparency_log_consistency_proof",
  "hashes": [
    "dGw0aPzu2N0pdc4C5ZAvNIbkXF7J6F9ZQLkPpV6v8Vg=",
    "9PSWm1T9RUmhjF6z6YQzB9CW6E2m2n3mK0aVgqf5Qm0=",
    "..."
  ],
  "checkpoint": "axt.anthropic.com/25f6429a-3293-49bf-afed-cb312911554b\n1207\nC6C4HzGRqDNlbu54LWCvpDX0NcB5DRTmLcjM4u5vWUI=\n\n— axt.anthropic.com/25f6429a-3293-49bf-afed-cb312911554b q83vATBFAiEAvL8m…(base64)…\n"
}
```

`type` is always `transparency_log_consistency_proof`. `hashes` is an array of base64 strings in RFC 9162 order, so he processes them in that sequence. `checkpoint` is the snapshot he wanted: the latest signed checkpoint, the one the proof extends to, and it carries the tree size.